**Q: I've maintained MCP servers for a while and have opinions about a protocol change. Do I just open a proposal, or is there something to do first?**

Read the SEP guidelines first. A SEP is a Specification Enhancement Proposal for the Model Context Protocol (MCP), and the guidelines describe the full process. After that, you can open a new SEP or weigh in on one that already exists.

If you plan to write your own, the roadmap last updated 2026-11-16 advises identifying the priority area it belongs to, raising it with the relevant Working Group, and bringing that group's support with the proposal. SEPs inside the priority areas get expedited review and have the best chance of acceptance. Those outside aren't rejected automatically, but they face a longer queue and a higher bar for justification.